The admin panel of a self-hosted photo gallery has blank boxes for a login provider's URLs, and its maintainer is guessing at what to type so that visitors can use Claude accounts.

No guessing is needed, because the discovery document for signing in with Claude (the configuration at `https://identity.anthropic.com/users/.well-known/openid-configuration`) lists three endpoints, all on `auth.claude.com`:

```
authorization_endpoint                 https://auth.claude.com/oauth/authorize
pushed_authorization_request_endpoint  https://auth.claude.com/v1/oauth/par
token_endpoint                         https://auth.claude.com/v1/oauth/token
```

The authorization path has no `/v1` prefix, while the other two do. The second endpoint accepts a pushed authorization request (PAR), which carries the parameters in a request body instead of a query string. If the gallery needs an endpoint that the discovery document omits, the general OAuth endpoints and parameters reference has the URL. Signing in with Claude is in beta, so endpoints can change.